A customer-reported problem that stays unresolved is not dropped: it is escalated into the open items of the oncall handoff. Earlier in the process, the root cause is traced through that customer's own failing case, the reporter gets a plain-language explanation, and drafts of both the reply and the fix are prepared, with sending left to a person. Follow-up continues until closure. This is the ticket path of `incident-investigate`, one of the skills in Anthropic's claude-tag-oncall plugin.